Capacity planning for a podcast show-notes generator rests on a simple sum of tokens in and tokens out. The app calls Claude Opus 4.7 with `inference_geo: "us"`, and its reserved per-minute allowance runs out about ten percent sooner than the sum predicts.

That allowance is Priority Tier capacity on the Claude API, and the setting explains the gap. US-only inference requests (`inference_geo: "us"`) on Claude 4.6 and later models draw down 1.1 tokens of capacity per token, for input and output alike. The rate matches their 1.1x pricing. A request with 2,000 ordinary input tokens and 1,000 output tokens counts as 2,200 and 1,100. All other output tokens count as 1 token per token.

The planner should multiply both sides by 1.1 for these requests. Priority Tier applies only to organizations with an existing commitment, since service tiers are legacy and commitments are no longer sold.